Before deciding whether his engineers should keep rating Claude's answers, Kenji, an Owner of a game studio's Claude Enterprise organization, wants to understand what happens to a thumbs up or thumbs down after someone clicks it. Guesses from the team chat have not settled the question.

Anthropic's Privacy Center is the place to look. The article titled "How long do you store my organization's data?" gives more information on how Anthropic collects, uses, and stores feedback data. After reading it, Kenji can act on his decision directly. On Claude Team and Enterprise plans, a Primary Owner or Owner uses the toggle for the "Rate chats" setting to manage whether members of the organization can submit thumbs up / thumbs down feedback to Anthropic.